**Walkthrough: from a Claude API usage report to two savings ceilings**

A team running an internal ticket-tagging tool on the Claude API pulls a usage report grouped by model. It shows total spend per model and nothing about which requests could wait, so the team segments it before estimating batch savings.

Grouping by `service_tier` comes first. This separates traffic that already runs through batch processing from standard-tier traffic. Next, a finer `time_bucket_width` exposes a spike at the same hour each night, which suggests a scheduled job. The report cannot say whether anyone waits on that job, so the team asks the tool's owner, who confirms the nightly run can finish later while daytime tagging cannot.

The batch ceiling, the most batching could save, is 50% of the spend on that nightly standard-tier traffic. The daytime requests add nothing to it. The team confirms the discount on the Pricing page before computing.

For prompt caching, the team isolates input that is shared and byte-stable across requests, the part that would become the cached prefix. Here it is a short system prompt. The ceiling comes from re-billing that spend at the cache-read rate of the model the tool uses. That rate is a fraction of base input price and differs by model, so it is looked up rather than assumed.

Both figures turn out minor, and the tool's whole bill is small. The team writes that no lever is worth changing and attaches the profile as evidence. An empty shortlist on a small bill counts as a successful outcome of the review.